Timeline minimap is the Claude Console's name for the zoomable overview, inside the session viewer, of a Claude Managed Agents (beta) session's activity over time. In a multiagent session, each thread gets a lane of its own. The minimap doubles as a navigation control: select a lane and the viewer shows that thread, or select a mark and the viewer jumps to the event that the mark stands for.